The Enterprise AI Transformation Guide for Life Sciences is a step-by-step playbook offered by Anthropic. Its subjects are AI governance, the selection of pilot projects, and scaling AI in regulated science. The guide also includes results from four named organizations: FutureHouse, Garvan Institute, Bluenote and Biomni. Anthropic presents it for download on the Life sciences AI adoption index page on claude.com.